**`User OAuth refresh failed (HTTP 404)` in Claude Code**

`User OAuth refresh failed (HTTP 404)` is an error on Claude Code v2.1.358 or earlier. It affects users who signed in without an API key and who work through an LLM gateway, the proxy an organization places before the model provider. Those versions send the sign-in renewal to the gateway, and a gateway that only serves models can't perform it. Updating to v2.1.359 or later fixes the problem, since those versions renew the sign-in at `platform.claude.com`. If your release channel doesn't offer that version yet, set a credential your gateway accepts, which overrides the sign-in.